`order`, the sort order on the local session messages endpoint of the Claude Platform Compliance API, has to stay the same while a client pages through a transcript. Each `page` cursor from `GET /v1/compliance/apps/sessions/local/{session_id}/messages` is bound to the `order` and to the session for which it was issued. A request that pairs the cursor with another sort order or another session gets a 400 `invalid_request_error` with this message:

```text
The page parameter is not a valid cursor for this request.
```